While building a job dashboard on top of an MCP client, Tomás noticed that the paging token from one server looked like an encoded offset. He wrote a helper that decodes it, adds to the number, and jumps ahead several pages.

That shortcut breaks a rule in SEP-1686 (Tasks, created 2025-10-20), the historical record of the experimental tasks feature that shipped in the `2025-11-25` Model Context Protocol specification. A requestor, meaning the party that sends the request, MUST treat `tasks/list` cursors as opaque tokens and must not try to parse or alter them. Tomás should delete the helper. His dashboard takes the `nextCursor` string from each `tasks/list` response, passes it unchanged as the `cursor` parameter of the next request, and stops when `nextCursor` is absent. The draft specification moves tasks to the `io.modelcontextprotocol/tasks` extension (SEP-2663), and the current specification holds the authoritative requirements.